**Q: I assumed canva-creator sends my whole content calendar to HubSpot in one batch request. Is that how it works?**

No. The HubSpot staging reference in the canva-creator skill, from Anthropic's small-business plugin, makes one call per content-calendar row, each to `POST /marketing/v3/social/posts`. Every request sends `campaignId`, `channelId`, `content.body` (the approved caption), `scheduledAt`, `attachments` (each with a `url`) and `status`:

```
POST /marketing/v3/social/posts
{
  "campaignId": "<campaign_id>",
  "channelId":  "<hubspot_channel_id>",
  "content": {
    "body": "<approved caption text>"
  },
  "scheduledAt": "2026-06-03T10:00:00Z",
  "attachments": [
    {
      "url": "<canva_export_png_url>"
    }
  ],
  "status": "SCHEDULED"
}
```

A calendar with several rows therefore produces the same number of requests, one social post each.